**`context_windows[]` and how Analytics filters treat bad values**

`context_windows[]` is the new spelling, in Claude's beta Usage and Cost Analytics API, of the legacy filter `context_window[]`. Like every filter list there, it holds up to 100 values. Filters don't report values they can't recognize: an API key ID or workspace ID that doesn't exist, or a `models[]` name with a spelling mistake, just matches nothing. The legacy Usage and Cost API behaved differently for IDs and answered an unknown API key or workspace ID with an error.